Three formats are accepted for a video feed's position and size in a Zoom Layers API layout: a pixel string such as the pattern `"Npx"`, a percentage string in the pattern `"N%"`, or a number. Width and height keep the aspect ratio, and overlapping elements are ordered by `zIndex`, with larger values sitting above smaller ones. The Zoom plugin's immersive-mode guide calls this position-and-size type a PixelValue and uses it in the Zoom Apps SDK method `drawParticipant`:

```javascript
await zoomSdk.drawParticipant({
  participantUUID: 'uuid-string',
  x: 0, y: 0, width: 640, height: 480, zIndex: 1
});
```